Assistant, user, system: that order repeats in the history of an agent that reminds Claude Fable 5.1 to group independent tool calls. The assistant entry is the model's turn with no changes. The user entry, `{"role": "user", "content": tool_results}` in Python, contains only tool results. The system entry is `{"role": "system", "content": BATCH_NUDGE, "clear_at": "next_user_message"}`, where `BATCH_NUDGE` holds the sentence "First privately list what you need next; then request every item that doesn't depend on another's result in this one response." This is the batching loop with turn-scoped system messages, a Claude API beta requiring `mid-conversation-system-clear-at-2026-08-21`.